**Q: I run a list of prompts through `query()` in a loop and print only the successful results. I figured a failed prompt would be skipped, but it ends the whole batch. Why?**

A single-shot `query()` in the Claude Agent SDK yields an error result and then raises in Python or throws in TypeScript. Filtering for `subtype == "success"` hides the error result but does not stop the exception. Put `try`/`except` (Python) or `try`/`catch` (TypeScript) inside the prompt loop, around each `query()` iteration, so you handle the failure and continue with the next prompt:

```python
for prompt in prompts:
    try:
        async for message in query(prompt=prompt, options=options):
            if isinstance(message, ResultMessage) and message.subtype == "success":
                print(f"Q: {prompt}\nA: {message.result}\n")
    except Exception as error:
        print(f"Call failed: {error}")
```

The TypeScript version wraps the `for await` loop the same way and can log with ``console.error(`Call failed: ${error}`)``.